Two `provider "anthropic"` blocks let one Terraform configuration manage both organization resources and Managed Agents resources on the Claude API. The first is the default block, which has no alias and runs with a workspace credential. The second carries an `alias`, and its `profile` argument names an organization-level profile. Splitting the work this way gives each block only the access it needs.

```hcl
provider "anthropic" {
  organization_id = var.organization_id
}

provider "anthropic" {
  alias           = "admin"
  organization_id = var.organization_id
  profile         = "admin"
}
```